Every new product line at a retail analytics firm gets its own workspace. The provisioning job creates the workspace, then makes a second call to link the firm's Amazon S3 bucket. The developer wants a single call.

The Admin API supports that for customer-owned storage, which keeps Sealed Safety Data in your bucket under Enterprise Frontier Safeguards (EFS, in beta). Send the same `inference_data_privacy` settings that an attach uses in a Create Workspace request. The name is `inferenceDataPrivacy` in Java and PHP, and `InferenceDataPrivacy` in C# and Go. The settings, as a Python value:

```python
inference_data_privacy = {
    "safeguards_storage": {
        "type": "external",
        "external_storage_id": "estrg_01SDCCSbTxrXDpWc1phhtcfK",
    },
    "human_review": {"type": "disabled"},
}
```

The new workspace uses EFS, even if the organization has Legacy Zero Data Retention (ZDR). The attach still doesn't take effect right away, so begin with test requests that hold no sensitive data.